**Q: I was learning about tokens to understand my Claude usage, and I saw the single word "tokenizer" split in two. Is that a bug?**

It's intentional. A tokenizer divides text into tokens, chunks of text with numerical IDs, and a subword tokenizer chops rarer words into pieces. In the example sentence "The tokenizer rocks.", the word comes out as two tokens:

```
[ token] [izer]
```

The reason is vocabulary size. The vocabulary is the set of unique token IDs a tokenizer can produce, and giving every niche word its own ID would make that set huge. Building rarer words from pieces means the vocabulary doesn't have to include as many specialized words. The price in this example is small: the sentence costs 5 tokens instead of the 4 it would cost at one token per word.